A tutoring platform runs long conversations in which Claude uses a partner's hosted course-catalog actions. The partner sometimes changes those actions mid-lesson, and the developer also wants a caching point at this group of tool definitions.

In the MCP connector, the beta Messages API feature for remote Model Context Protocol (MCP) servers, both needs map to optional fields on the `mcp_toolset` entry in the request's `tools` array.

The `cache_control` object configures a prompt caching breakpoint for that toolset.

The toolset's own `tools` array, distinct from the request-level one, carries a pinned copy of the server's tool list. With the list pinned, a change on the server does not alter what Claude receives partway through a conversation. Pinning requires the `mcp-client-2026-09-15` or `mcp-client-2026-11-21` beta header; `mcp-client-2025-11-20` does not support it. The developer sends one MCP beta header that the platform in use accepts.